A cruise line's developer renders each Claude plugin's parts as a grouped list and flags blank descriptions as author mistakes. Every external connector and command-line tool gets flagged.

Those blanks are by design in the Plugins API, offered to Claude Enterprise organizations. `components` lists what the served version (the one members get) contains, with entries of this shape:

```json
{"type": "mcp_server", "name": "bookings", "description": null}
```

`description` is always `null` for MCP servers, hooks, and CLIs. Their names also follow special rules: an MCP server uses its key in the manifest, a hook uses the event it runs on, and a CLI uses the executable's name.

Entries arrive in the type order `skill`, `mcp_server`, `command`, `agent`, `hook`, `cli`, and then by name, so no extra sorting is needed. The whole field is `null` when components were not recorded.